**Two proxy doubts before I ship. My Java service talks to the Claude API over HTTPS, yet my Anthropic Java SDK builder has the line below. Is the type wrong? Also, ops just announced the proxy will start demanding a password.**

```java
.proxy(new Proxy(Proxy.Type.HTTP, new InetSocketAddress("proxy.example.com", 8080)))
```

The type is fine as written. Despite its name, a `Proxy.Type.HTTP` proxy given to `AnthropicOkHttpClient.builder()` carries HTTPS requests too, so leave that line alone.

The password is handled by a second builder method. Once the proxy requires one, call `proxyAuthenticator()` on the same builder. It goes alongside `proxy()` and does not replace it: `proxy()` still supplies the proxy's hostname and port.